The team behind a recipe-sharing mobile app feeds its code to an agent by pasting files into messages one at a time. Reviews miss context because half the project never gets pasted.

Claude Managed Agents (beta `managed-agents-2026-04-01`) can mount the GitHub repository instead, placing the code at a path for the agent to work with. The repository is listed as a `github_repository` entry in the `resources` array when the session is created with `POST /v1/sessions`. The agent referenced by the session must already exist. In cURL:

```bash
curl -X POST https://api.anthropic.com/v1/sessions \
  -H "Content-Type: application/json" \
  -H "x-api-key: $ANTHROPIC_API_KEY" \
  -H "anthropic-version: 2026-10-21" \
  -H "anthropic-beta: managed-agents-2026-04-01" \
  -d '{
    "agent": { "type": "agent", "id": "agent_abc123", "version": 1 },
    "environment_id": "env_abc123",
    "resources": [
      {
        "type": "github_repository",
        "url": "https://github.com/owner/repo",
        "mount_path": "/workspace/repo",
        "authorization_token": "ghp_...",
        "checkout": { "type": "branch", "name": "feature-branch" }
      }
    ]
  }'
```